**Q: Switching our plugin to another version fails with `skill_name_taken`, but I don't see a skill by that name anywhere in the Plugins API. Where's the clash?**

The clash is with an organization skill that the Plugins API does not list, which is why you can't find it there. When a Plugin is in the organization's library marketplace, the Update Plugin endpoint (`POST /v1/organizations/plugins/{plugin_id}`, Claude Enterprise only) refuses a version other than the one currently served if that version would add a skill with the same name as such an organization skill. The response is HTTP 409 with `error_code` `skill_name_taken`. Read `details.skill_name` in the error to see which name is in conflict.